A printed batch `id` is the final output of Anthropic's Python example for retrying refused Claude batch requests. Before that, each refused prompt is wrapped as a user message and addressed to `claude-opus-4-8` with a `max_tokens` value of 1024, as shown here (`prompts` holds the original text by `custom_id`). The ended batch to scan for refusals is named by the environment variable `MESSAGE_BATCH_ID`.

```python
"params": {
    "model": "claude-opus-4-8",
    "max_tokens": 1024,
    "messages": [{"role": "user", "content": prompts[entry.custom_id]}],
}
```